Keys defined in the OpenTelemetry variable `OTEL_RESOURCE_ATTRIBUTES` show up as labels on the metric datapoints that Claude Code emits, since Claude Code attaches them by default. If you want those keys kept off the datapoint labels, the environment variable to change is `OTEL_METRICS_INCLUDE_RESOURCE_ATTRIBUTES`, and the value that excludes them is `false`. In a `settings.json` file it looks like this:

```json
{
  "env": {
    "OTEL_METRICS_INCLUDE_RESOURCE_ATTRIBUTES": "false"
  }
}
```